**Q: If I dismiss something in Claude Security, will it pop up again on every scan? And can I undo it if I change my mind?**

It stays closed, and you can undo it. When a later scan reports the same issue, Claude matches it to the finding you dismissed and keeps it closed. You can reopen a dismissed finding yourself at any time.

When you dismiss a finding in Claude Security (in beta on Enterprise plans), you can give one of these reasons:

- false positive
- accepted risk
- duplicate
- another reason

You can also add a triage note, for instance to record why your team accepted the risk.